**Where exactly do I list the domains my MCP App wants to iframe in Claude?**

You declare them on your MCP server. Add one entry for each origin that the view puts in an `<iframe>` to `_meta.ui.csp.frameDomains` on the view's `ui://` resource. The `_meta` object belongs on the content item that your `resources/read` handler returns. This one declares a single origin:

```json
{
  "_meta": {
    "ui": {
      "csp": {
        "frameDomains": ["https://editor.example.com"]
      }
    }
  }
}
```

Write each entry as an `https` origin with no path and no trailing slash. The declaration alone doesn't make the site load, because Claude also has to allow the origin for your connector.